**Describing a function so Claude can call it**

To tell Claude what a tool is called, what it does and which input it takes, a Python application writes a dictionary for the Claude API. The label goes in `name`, the purpose in `description`, and the expected input in `input_schema`. The Claude Cookbook calculator recipe from April 3, 2024 needs one mandatory string, the math expression, so it defines its `calculator` tool this way:

```python
tools = [
    {
        "name": "calculator",
        "description": "A simple calculator that performs basic arithmetic operations.",
        "input_schema": {
            "type": "object",
            "properties": {
                "expression": {
                    "type": "string",
                    "description": "The mathematical expression to evaluate (e.g., '2 + 3 * 4').",
                }
            },
            "required": ["expression"],
        },
    }
]
```